**Q: `BetaTool`, `BetaRunnableTool`, `InputSchema`: I keep mixing these C# types up. How do they fit together?**

They nest. For the beta tool runner in Claude's C# SDK, `BetaRunnableTool` is the outer object, and its `Run` delegate holds your code. Its `Definition` is a `BetaTool` with `Name`, `Description` and an `InputSchema`, which lists `Properties` as a `Dictionary<string, JsonElement>` along with the `Required` names.

```csharp
Definition = new BetaTool
{
    Name = "get_weather",
    Description = "Get the current weather in a given location.",
    InputSchema = new InputSchema
    {
        Properties = new Dictionary<string, JsonElement>
        {
            ["location"] = JsonSerializer.SerializeToElement(new { type = "string" }),
        },
        Required = ["location"],
    },
},
```

Pass the finished tool, here `getWeatherTool`, as the second argument when you create the runner. `RunUntilDoneAsync()` then drives it to the end:

```csharp
var runner = client.Beta.Messages.ToolRunner(
    new MessageCreateParams
    {
        Model = Model.ClaudeOpus5_6,
        MaxTokens = 1024,
        Messages = [new BetaUserMessageParam { Content = "What's the weather in San Francisco?" }],
    },
    [getWeatherTool]
);

Console.WriteLine(await runner.RunUntilDoneAsync());
```